**Incident review (practice scenario): the file that came back empty**

Imagine a Python service that runs Claude's text editor tool (`str_replace_based_edit_tool`, type `text_editor_20250728` for Claude 4 and later models). After one `str_replace` edit, a production module is empty and no copy exists.

**What went wrong.** The replacement text held invalid Unicode, the write raised an error, and an error at that point leaves the file empty. Nothing had been backed up beforehand.

**Repair one: a write that tolerates bad characters.** Opening the file with `errors="replace"` writes `?` in place of invalid Unicode. The handler below reads the file as UTF-8, counts occurrences, returns an error for zero or several matches, and writes only when the count is one.

```python
def safe_replace(file_path, old_text, new_text):
    with open(file_path, "r", encoding="utf-8") as f:
        content = f.read()

    count = content.count(old_text)
    if count == 0:
        return "Error: No match found"
    elif count > 1:
        return f"Error: Found {count} matches"
    else:
        new_content = content.replace(old_text, new_text)
        with open(file_path, "w", encoding="utf-8", errors="replace") as f:
            f.write(new_content)
        return "Successfully replaced text"
```

**Repair two: a copy before any edit.** An application should copy files before Claude is allowed to change them, above all important or production code.

```python
import os
import shutil
import uuid

def backup_file(file_path, backup_dir):
    backup_name = f"{uuid.uuid4()}-{os.path.basename(file_path)}"
    if os.path.exists(file_path):
        return shutil.copy(file_path, os.path.join(backup_dir, backup_name))
    return None
```

A UUID prefix gives every backup a unique name, `shutil.copy` makes the copy, and the helper returns `None` when the file doesn't exist. The team places `backup_dir` outside every directory that Claude can edit.